**Streaming strict tool inputs on Claude Haiku 4.5: can I trust the notes in the streaming guides?**

Not for that model. Anthropic's "Streaming messages" and "Fine-grained tool streaming" pages each include notes on strict tool inputs, the inputs to tools defined with `strict: true`. Those notes describe only models later than Claude 5.5. Claude Haiku 4.5 (`claude-haiku-4-5-20251001`) is in the earlier group, made up of Claude Mythos Preview and every model with a version number of 5.5 or lower. When you write Claude API streaming code for Claude Haiku 4.5, don't base it on those strict-input notes. They become relevant when your request names a model later than Claude 5.5.